The two programmers who understand a bank's oldest system retire next year. Their team lead fears that decades of know-how, scattered across old files and held in their heads, will leave with them.

Anthropic's financial services guide to building autonomous AI agents treats this under code modernization and legacy system migration as documentation and knowledge preservation, which it says captures decades of embedded expertise. It describes two routes.

For what is already written down, Claude analyzes existing documentation, code comments and runbooks, and synthesizes the information into knowledge bases. For what the experts know, interactive sessions with them generate technical documentation, architectural diagrams and training materials. The guide says this ensures successful knowledge transfer across technology generations. The team lead would gather the written material for Claude and schedule sessions with both programmers before they go.